**Timeline: legal AI adoption and Anthropic's deployment guide**

The three survey figures below come from a 2026 FTI Consulting / Relativity General Counsel Report, which Anthropic cited when it released guidance for legal teams adopting Claude. The report measured the share of general counsel, the chief lawyers of their organizations, who reported generative AI use within their teams.

**2023.** Just 20% of general counsel reported such use.

**The year before the 2026 report.** The share had risen to 44%.

**2026.** The report put the figure at 87%.

**May 15, 2026.** Anthropic published the article "Deploying Claude across the legal industry." It presented a practical deployment guide meant to help legal industry leaders chart their Claude rollout.

The guide announced that day has three main strands. It goes through each Claude product, it covers the connectors and practice-area plugins purpose-built for legal work, and it lays out an adoption plan in three phases. Among its contents is a product matrix that tells teams when to use Chat, Claude Cowork, the Claude Microsoft 365 add-ins, and Claude Platform.

Anthropic also included its own experience. The guide describes how the company's legal team uses Claude to speed up its most tedious processes, and the article names two examples: contract redlining and marketing content reviews.